**Telling Claude what an argument means and that it is mandatory**

A stock lookup tool depends on a product code, and Claude should know both that the code is needed and what it stands for. A `json` tag gives the field its name. In the Anthropic Go SDK, input structs for the beta tool runner carry the remaining information in a second tag on the same field:

```go
type StockInput struct {
    SKU string `json:"sku" jsonschema:"required,description=The product code"`
}
```

That second tag is `jsonschema`, and its value here is `required` followed by a comma and `description=` with the explanation.